A legal ops analyst added several services to his team's configuration file last month. He assumes they all work because they are listed there, and he wants setup to confirm it.

The cold-start-interview skill, the setup interview of the employment-legal plugin in Anthropic's claude-for-legal repository, does not take a listing as proof. It separates two states. A connector that appears in `.mcp.json` is only *available*. A connector that is actually responding is *connected*. The skill says that confusing the two "destroys trust."

The skill therefore tells Claude to test each connector where it can, by calling a simple MCP tool such as a list or a search, and to report ✓ only after a successful response. Its rule is "Never report ✓ based on configuration alone." The analyst's listed services earn a ✓ only if the test call to each one succeeds.